After a connector is working, the custom-connector skill in Anthropic's Claude for Manufacturing plugin has Claude register it by recording four things concretely rather than as a general capability claim. The first is what it reaches, listed as specific entities and fields instead of a label like "NetSuite data." The second is what it cannot do, and the third is how it refreshes. The fourth is which skills it now unblocks, each named specifically so the person who asked for the connector can see the actual payoff.